# Troubleshooting: Microsoft Foundry values from a bootstrap server do not take effect

This entry applies to Claude Desktop on 3P (Claude Desktop with a third-party inference provider) when a bootstrap server, the server at `bootstrapUrl` that delivers configuration to the app, supplies Microsoft Foundry keys.

## Users see an approval dialog, or a value has not applied

Four keys require consent: `inferenceFoundryResource`, `inferenceFoundryBaseUrl`, `inferenceFoundryTenantId` and `inferenceFoundryClientId`. When a bootstrap server delivers one of them, the value applies only after the user approves it. Approval is not needed if machine-scoped device management set the bootstrap server's address. The `trustBootstrapDelivery` key overrides this default behavior.

Check how `bootstrapUrl` reached the device. Alternatively, set the keys in an MDM profile, the local configuration file or the Enterprise Admin Console, where values need no approval.

## The gateway address is ignored

`inferenceFoundryBaseUrl` (available since version 2.110.0) holds the full base URL, path included, of a gateway or proxy that stands in for `https://RESOURCE.services.ai.azure.com/anthropic`. Besides needing consent, this key is origin-pinned. Claude Desktop drops a URL delivered by a bootstrap server unless it shares the origin of `bootstrapUrl`.

Compare the two origins. If they differ, these are the ways forward:

- Use a gateway URL on the same origin as `bootstrapUrl`.
- Set `bootstrapOidc`, which lifts the limit.
- Deliver the value through an MDM profile, the local configuration file or the Enterprise Admin Console, where the limit does not apply.

Whichever route you take, confirm that the URL belongs to a gateway or proxy that you operate. Requests sent there include the user's Entra ID token, the API key or the helper script's output.